Kenji integrates a vendor's system that answers for one person per request, and he can't change it. Before connecting Claude, he wants a practice setup with the same limitation.

The Claude Cookbook's Programmatic Tool Calling (PTC) tutorial, published November 24, 2025, provides one: a mock team expense API in Python, designed to need multiple invocations and return large results. Its `get_expenses` tool takes two inputs, `employee_id` and `quarter`:

```json
{"employee_id": "ENG001", "quarter": "Q3"}
```

One call covers a single employee for a single quarter and can return several hundred records with receipt URLs, approval chains and merchant details. In the baseline run with traditional tool calling on the Claude API, `claude-sonnet-4-6` therefore called it eight times, for ENG001 through ENG008. PTC fits third-party APIs like Kenji's that cannot be modified directly, because Claude writes code that invokes the tools in the Code Execution environment.